**Which tunnel header goes with Managed Agents?**

*I've shipped MCP tunnels with the Messages API already. Now I'm adding the same private server to a Claude Managed Agents session and can't find the matching `mcp-client` value.*

None is listed. For MCP tunnels on Claude Platform, a research preview that connects a workspace to private Model Context Protocol (MCP) servers, the required beta headers are `mcp-client-2026-11-21`, `mcp-client-2026-09-15` or `mcp-client-2025-11-20`. They are tied to the Messages API alone, and the tunnel requirements name no header for Managed Agents.

In the Claude Console, create a session on the Sessions page and select **Create new agent**. Under **MCP servers**, click **MCP server**, open the dropdown, pick the tunnel, and fill in **Subdomain** and **Path**. The tunnel appears only if it is in the session's workspace and has at least one active certificate.